On Monday morning a developer at a clinic-scheduling startup finds two kinds of failure in her logs. Some lookups of a Zoom call came back as not found, and others were refused as unauthorized. The partner-built Zoom plugin for Claude covers both in the error table of its "Meeting Details with Event Subscription" guide, and they have different causes. A 404 on GET /meetings is caused by an invalid meeting ID, and the solution is to verify that the meeting ID exists. She checks the value placed in `GET /meetings/{meetingId}`. A 401 on an API call is caused by an expired token, and the solution is to refresh the access token. That token is the credential her request sends in its `Authorization: Bearer` header. She therefore corrects the ID for the 404s and refreshes the token for the 401s.